# AWS, Azure and Google Cloud keys compared in `anthropic_external_key`

In the Anthropic Terraform provider, the `anthropic_external_key` resource describes where an organization's encryption key lives through `provider_config`, which has a nested attribute for each of three clouds.

| Nested attribute | Fields |
|---|---|
| `aws` | `kms_arn`, `region` |
| `azure` | `tenant_id`, `key_name`, `vault_uri`, `client_id` |
| `gcp` | `key_name` |

For AWS, `kms_arn` is the key's full ARN, and an omitted `region` is derived from it. Claude Platform on AWS rejects alias ARNs and requires that the organization's own key be single-Region.

Azure has the most fields. `tenant_id` is the Azure AD tenant ID, and `vault_uri` is the Key Vault data-plane URI, in the form `https://{vault-name}.vault.azure.net` or `https://{hsm-name}.managedhsm.azure.net`. Leaving out `client_id` selects Anthropic's multitenant app; it is supplied only for a single-tenant app registration in the customer's directory.

Both Azure and Google Cloud have a `key_name`, with different meanings. On Azure it is the name of the key within the vault. On Google Cloud, where it is the only field, it is the full resource name of the Cloud KMS key.

The rules for editing differ as well. In general, `provider_config` can be changed only while no workspace, active or archived, has the key as its `external_key_id`. Afterward Terraform still plans an update, which the API refuses, and the apply fails. A Google Cloud key is stricter: its provider and its `key_name` can never be changed. On Claude Platform on AWS (`platform = "aws"`), a change to `provider_config` replaces the key instead.